A high school chemistry teacher keeps cramming full sentences onto his slides because he is afraid of forgetting what to say, and his students end up reading instead of listening.

Speaker notes in Claude Slides, the feature that builds a deck in a conversation with Claude, fit this problem. Claude can write the notes for him. If he asks for them as a script to read from, the explanation moves into the notes and the slides can carry less text. A request such as "Write speaker notes for every slide as a script I can read aloud" does it. He can also type notes of his own under each slide. Whether Claude wrote them or he did, notes never appear on the slide itself, so the slides his class sees show none of his script.